After a failed attempt to add her company's plugin catalog on claude.ai, a product manager named Hannah spots "Connect to GitHub" on the Browse tab of the dialog, clicks it, and signs in. The catalog, hosted on the company's GitHub Enterprise Server (GHES) instance, still cannot be added.

That option signs in to github.com, and a github.com sign-in grants no access to GHES repositories. The marketplace dialog does not point to the GitHub Enterprise connect flow, so she has to reach it elsewhere.

Hannah goes to claude.ai/code, opens the repository picker, and selects the connect option for her GHES instance. With her GitHub Enterprise account linked to Claude, she returns to her user settings and adds the plugin marketplace again. GHES support is available for Team and Enterprise plans.